`QUICKDESIGN_SUPABASE_ANON_KEY` is the environment variable that holds the Supabase API key for the QuickDesign CLI (`@quickdesign/cli`). It accepts two formats, the legacy anon JWT and the new `sb_publishable_...` key. The CLI uses the key for token refresh and for its `design` subcommands, which call PostgREST directly while row-level security (RLS) scopes the data to the user. A production default ships in the binary. It can be overridden through the variable or through the config file, for example after a key rotation:

```bash
quickdesign auth config set supabase_anon_key <key>
```